An associate general counsel at a software reseller has fifteen minutes to proofread what was recorded about his team during onboarding, and he wants to know where corrections tend to be needed. The cold-start-interview skill of the `commercial-legal` plugin, part of Anthropic's claude-for-legal repository, names the parts of the practice profile most often adjusted after first setup. There are three: the escalation thresholds and approval matrix (who can approve what, and when it goes higher), the playbook positions on limitation of liability, indemnity and DPA (written "LoL / indemnity / DPA"), and the "one thing" deal-breaker. The skill has Claude mention these in its closing note on changeability. He can check them in `~/.claude/plugins/config/claude-for-legal/commercial-legal/CLAUDE.md`, a plain text file that he can edit directly.